**Q: I assumed the cost skill in the Eon plugin for Claude only reports on AWS, and only in dollars. True?**

That is mistaken on both counts. The `cost-explorer-query` skill, included in the Eon plugin in the Claude marketplace, answers Eon customer questions about cloud-resource consumption. Its listing covers EC2, RDS, S3, Azure, or GCP storage, so it reaches beyond AWS. Consumption can be expressed in GB/month or in USD/credits. Questions can concern an account, a project, or a department, across any time range. An Eon customer might ask, for example, how many GB/month one department spent on S3 storage over a chosen period, or what a project spent on GCP storage in USD/credits.